**My polite hint about reasoning did nothing**

*I put "feel free to reflect a bit if useful" in the system prompt, hoping Claude would reason more. No change. Is prompting useless here?*

Prompting works, but it's the second tool to reach for. With adaptive thinking on the Claude API, Claude decides how much to reason, and effort (`low`, `medium`, `high`, `xhigh`, `max`) is the better lever: its levels are calibrated, while prompts are sensitive to the exact words. Raise effort first. If Claude still thinks too little at that level, replace the soft hint with a more direct phrasing, which is the fix whenever one wording has no effect:

```text
This task involves multistep reasoning. Think carefully before responding.
```

No effort level guarantees a thinking block, so your code should still handle responses without one.